Notes for next oncall is the last of five sections in the `oncall-handoff` report template from Anthropic's claude-tag-oncall plugin. Its notes are dated, concrete and short. Typical entries are planned maintenance, a flaky dependency to distrust, a customer mid-migration, or a runbook step that turned out wrong, given with the correction. It also allows one line for requests that the outgoing oncall fielded, provided there were enough of them to form a pattern.